Records that seem absent from `/phone/users` or from Zoom Phone call list endpoints are treated as a pagination question. Keep requesting pages until `next_page_token` runs out, and leave the query filters unchanged from one page request to the next. To catch loops or pages returned twice, deduplicate results and log an audit of the pages fetched. "Pagination and Incomplete Result Sets", in the Zoom plugin's "Forum-Derived Top Questions (Phone)" reference for Claude, sets out these steps.